**A closed call produces a result too**

The server can close a tool call while your code is running it, for example at an interrupt, and it then writes a result for that call. One of the short scripts that the agent uses to make calls can send a result as well. In Claude Managed Agents (beta) sessions with async tools, both use the same event type that your client uses, `user.custom_tool_result`, so seeing the event doesn't confirm that your own answer was recorded.